An app that reads the opt statuses of phone numbers tied to an SMS consent in Zoom Phone uses either `phone:read:sms_consent_number_opt_status:admin` or `phone:read:sms_consent_number_opt_status:master` as its granular OAuth scope. The Zoom plugin for Claude, found in the anthropics/knowledge-work-plugins repository, records both in `granular-scopes.md` under its SMS Consent heading, against the endpoint named "List opt statuses of phone numbers assigned to SMS consent".